**Nothing changed, nothing dropped**

When history goes back to the Claude API exactly as it was first sent, a model with preserved thinking, for example Claude Opus 5.5, has no reason to lose its earlier reasoning, because each block's signature still matches the conversation before it. With the beta `thinking-binding-controls-2026-08-01` on the request, that outcome appears as `input_transformations: []`. The control request in the self-test of `drop_block_probe.py`, a Python probe, looks for exactly this empty array. An entry reporting a drop at that point would mean something on the request path is altering the history.